**An MCP server dropping out in Claude Code without tool search**

An unplanned MCP server dropout, such as a stdio server whose process exits, does not invalidate the prompt cache in a Claude Code session that runs without tool search. In such a session MCP tool definitions load upfront into the request. When the server goes away through no action of yours, its definitions stay unchanged in the next request, so the cached prefix still matches. Removing a tool on purpose is different and does invalidate the cache.